**Get Stuff Done, Brainlabs' task agent**

Get Stuff Done is a task agent that the media agency Brainlabs runs as part of its Managed Agents setup inside Notion. It works tickets on a Kanban-style board. A Notion agent tags a task with "Claude" when it judges the work complex enough, and the managed agent picks it up from there. It draws on the company's skills library and on connectors to Slack, Google Calendar and other platforms to produce outputs like PowerPoints and research documents. Anthropic's case study says Brainlabs used the agent on its own projects, including managing the Claude Cowork rollout.